**Q: When I deploy an agent, can I choose a particular version of it, or do I always get the newest one?**

You can do either. In the Claude API's Managed Agents beta, the `agent` parameter of Create Deployment (`POST /v1/deployments`) comes in two forms. Passing the agent ID as a plain string, such as `"agent": "YOUR_AGENT_ID"`, pins the latest version. Passing an `agent` object that gives both the id and the version lets you name the specific version to deploy.

Both forms carry the same conditions: the agent has to exist, and it must not be archived. Check its status before pointing a deployment at an older agent.